**Will I get an Activity Feed event when a teammate changes a Cowork scheduled task or a Claude Code routine?**

You won't. The Compliance API's Activity Feed has no record of a user creating, editing, or deleting a Cowork scheduled task or a Claude Code cloud scheduled task (the current name for routines). No Compliance API endpoint lists these tasks either.

Runs are partly visible. Cowork runs appear as remote sessions, and `scheduled_task_id` names the task that started each one. Claude Code runs are cloud sessions, which usually aren't returned unless they belong to a project in the new projects experience, where coverage is in beta.

Be careful with deletion: removing a task also deletes the sessions that its runs started.